**Microsoft Entra** is the tile to select after clicking **Connect workload** at `platform.claude.com/keys/workload-identity` when an Azure managed identity should call the Claude API. It starts a Claude Console wizard that creates three Anthropic resources: a federation issuer for the Entra tenant, a service account, and a federation rule that matches the token's claims and targets that service account. The configuration values are the same whether you type them into the wizard or send them to Anthropic's Admin API.